**Acceptance checklist for a client that handles approvals**

A program that drives Claude Managed Agents sessions may have been written first for the Claude API. There, calls from the agent toolset (the agent's built-in tools) don't wait for approval by default, so the program might contain no code for a waiting call. On Amazon Bedrock, where the service is in beta, the client must handle such calls. Test it against these items before release.

- [ ] **It expects three outcomes from `auto`.** With no permission policy in `default_config`, the agent toolset and MCP toolsets get `auto`. A call may go ahead unapproved, pause for approval, or be denied.
- [ ] **It also works under `always_ask`.** Those toolsets fall back to this default where `auto` isn't available, and then each call needs approval.
- [ ] **It never counts on a timeout.** The session has no time limit on a waiting call. Only the client ends the wait, by responding to the confirmation request or by interrupting the session.
- [ ] **It sends one confirmation per request.** Three pending calls need three requests.
- [ ] **It answers promptly on AgentCore Runtime.** That service gives each session its own container, and the container and its files can be gone before a long wait ends.
- [ ] **It receives the field that it reads on custom tool events.** If the client inspects `evaluated_permission` on `agent.custom_tool_use` events, the agent needs a `permission_policy` on at least one custom tool. Without one, the events don't include that field.